The mouse actions in Anthropic's claude-quickstarts `browser-use-demo` are shared with computer use, but in the browser demo they accept either a `ref` (an element reference) or a `coordinate`. The click actions are `left_click`, `right_click`, `middle_click`, `double_click` and `triple_click`. `hover` moves the cursor without clicking, for tooltips and dropdowns. `left_click_drag` drags from start_coordinate to coordinate, while `left_mouse_down` and `left_mouse_up` give fine-grained mouse control.